Picture a second browser tab that opens its own stream, with previews requested, halfway through an agent's long reply. That tab shows no incremental text for the reply in progress, because the model request began before its connection existed. The same happens to a client that reconnects mid-reply, whether it reads a session-level stream or a thread stream. Claude Managed Agents (beta) ties live-preview deltas (`event_delta`) to the opted-in connection for as long as it is open, and does not replay them on reconnect.